**Q: Must I add a fresh effort message on every turn to keep Claude at `low`? That seems noisy for a long chat.**

One message is enough. In per-message effort, a beta feature of the Claude Messages API on select models, the level set by an effort-only `system` message is not a single-reply setting. After it starts, it stays in effect for later turns until a later message changes it. Keep the original message in place on subsequent requests, along with the `mid-conversation-output-config-2026-07-01` beta header.

This also means the level won't revert by itself after one answer. When a harder question arrives and you want more effort again, add another message after the content you have already sent:

```json
{"role": "system", "content": [], "output_config": {"effort": "high"}}
```